An auction house's lot-description writer on Claude Opus 4.8 lets Claude reason about the first item, then switches reasoning off for quick rewording requests. The stored reasoning fields are empty strings, so the developer assumed they cost nothing. The input counts say otherwise.

Two rules on the Claude API account for the gap. A kept thinking block counts at the length of the full thinking behind it, even when its `thinking` text is empty. And turning thinking off doesn't guarantee the history is free of it: blocks from earlier turns can still remain in context and be billed as input. Claude Opus 4.8 keeps thinking from all earlier turns by default. Token counting gives the real size of the conversation before it is sent, and thinking block clearing changes which blocks are kept.